**Seeing what was sent to a subagent during its run**

A host that wants to show the messages a subagent received and read while working can get them from the Claude Agent SDK for TypeScript as of release 0.3.285. They come back alongside the subagent's other messages. Paging code should account for them, since the extra rows are included when `offset` and `limit` are applied. The function that gained this behavior is `getSubagentMessages()`.